**`OrganizationComplianceSettings` object**

`OrganizationComplianceSettings` is the object that the Claude API returns from a successful call to Update Compliance Settings, `POST /v1/organizations/compliance_settings`. In the HTTP 200 example below, `type` has the value `compliance_settings`, and `state` appears in object form and shows that the Compliance API is enabled for the organization:

```json
{
  "state": {
    "type": "enabled"
  },
  "type": "compliance_settings"
}
```